A logistics company runs its shipment-tracking assistant on the Claude API and is adding deployments on Microsoft Foundry and Google Cloud. The developer has started a lookup table that translates each beta feature's name per cloud, assuming every vendor renames them.

That table is unnecessary. Claude beta names are the same on every platform that accepts them. What varies is availability, since not every platform accepts every beta, and in one case how the name is sent. Claude Platform on AWS, Microsoft Foundry, Google Cloud and Claude in Amazon Bedrock (`bedrock-mantle` endpoints) all take beta names in the `anthropic-beta` request header, as the Claude API does:

```
anthropic-beta: thinking-binding-controls-2026-08-01
```

Amazon Bedrock's InvokeModel API is the exception and reads the names from the request body. The developer should therefore track which betas each platform accepts and which delivery method it uses.